**The `slack_channel` response in the Claude Tag API**

A `slack_channel` object, read with `include_inherited` set to `true` from the Claude Tag API (beta, Claude Enterprise only), describes one Slack channel. Its main parts:

- `id`: the channel's `slch_` ID.
- `slack`: Slack's own `workspace_id` and `channel_id`.
- `settings`: `enabled`, `instructions`, `model`, `environment_id`, `guest_policy` and `reply_mode`.
- `sources`: the origin of each of those six settings.

An excerpt shows the identifying fields:

```json
{
  "type": "slack_channel",
  "id": "slch_011CZkZmRt4vNq8sHbYw2KdX",
  "slack": {
    "workspace_id": "T01ABCD2EFG",
    "channel_id": "C05HJKL6MNP"
  }
}
```